A developer adapting Anthropic's lesson-planning skill for her district wants to change what the finished documents look like without loosening what they must contain. She needs to know which file governs which.

In the GitHub repository anthropics/k12-teacher-skills, the `k12-lesson-plan-creation` skill keeps content and appearance apart. Its output contract, `references/output.md`, is loaded at Step 5, before any document is made, and this happens on every path. Each rule in that file is a hard requirement for the content of the documents.

Appearance is decided elsewhere, by the path's rendering file: `rendering/claude-artifact.md` or `rendering/docx.md`. The developer therefore looks in the rendering file for questions about how a page looks, and in `references/output.md` for rules such as paragraph length or identical wording across documents, which hold whichever path produces the package.